Claude Desktop 4.23118.0 or later on a Windows device can transfer files, such as attachments, to an SSH remote session's host without the host's SFTP service. This applies when the device connects with its OpenSSH client and the login asks for a one-time code or a PIN. If the device uses the app's built-in SSH client instead, those transfers go through the SFTP service, although the built-in client supports less of the user's SSH configuration.